**More budget was added, but the run is still paused**

Raising a session's budget normally restarts a workflow run that paused there, and so does removing the budget. With Claude Managed Agents (beta), a run (one execution of the agent's multi-agent program) stays paused after that change when an interrupt also paused it. Without an interrupt, the resume shows up as `workflow_run.status_running`. The earlier pause, which happened when a running run reached the budget, was reported by `workflow_run.status_idle`. Any run the agent launches while the budget is already reached starts out idle.